Daniel is the only computational biologist at a small drug discovery company. His model training kept failing in a way that matched none of the fixes he had tried, and he had no colleague down the hall to ask. He wanted to know where else to turn.

He was using scvi-tools, and the scvi-tools troubleshooting guide in Anthropic's bio-research plugin ends with four places to get help, numbered in this order:

1. The documentation, at https://docs.scvi-tools.org/
2. GitHub issues, at https://github.com/scverse/scvi-tools/issues
3. The Discourse forum, at https://discourse.scverse.org/
4. The tutorials, at https://docs.scvi-tools.org/en/stable/tutorials/index.html

The documentation and the tutorials are both hosted under docs.scvi-tools.org, and the issue tracker is in the `scverse/scvi-tools` repository on GitHub. Daniel began with the documentation, as the first entry suggests, and bookmarked the other three addresses for later.